**Blank slate question: no channel, workspace or org default has anything configured in Claude Tag. What values apply?**

Two settings have concrete fallbacks, and four stay empty. With nothing set on the Slack channel, its workspace or the organization's Slack defaults, the values that apply are:

```json
{
  "enabled": true,
  "instructions": null,
  "model": null,
  "environment_id": null,
  "guest_policy": {"type": "restrict"},
  "reply_mode": null
}
```

Claude is therefore on, and the guest policy, which governs what Claude does while a Slack guest is in the channel, is `restrict`. A `null` in `model` doesn't mean that no model runs; it stands for the product's default model. For `reply_mode`, only the channel's own value is considered. These names come from the beta Claude Tag API, which only Claude Enterprise organizations can use.